**Questions and answers: skill settings in the Compliance API feed**

*Where do changes to an organization's skill settings show up?*

They are returned by `GET /v1/compliance/activities` inside `ClaudeOrganizationSettingsUpdated` activities. Open the activity's `updates` array and read each entry's `type`, which identifies the setting that changed.

*How can I see the old and the new state?*

A setting-change entry pairs `previous_value` with `current_value`. Either field may be absent or null, so read them defensively.

*Is there one switch for Claude.ai skill sharing?*

There are three separate types. `claude_ai_skill_sharing_enabled` reports the Claude.ai skill sharing setting. `claude_ai_skill_sharing_org_enabled` reports organization-wide skill sharing, and `claude_ai_skill_sharing_group_enabled` reports group-based skill sharing. All three carry a boolean or null in both value fields. In Python, one prefix test catches them:

```python
sharing = [
    u for u in activity["updates"]
    if u.get("type", "").startswith("claude_ai_skill_sharing_")
]
```

*Does that prefix also catch security scanning?*

No. The organization's skill and plugin security scanning setting has its own type, `claude_ai_skill_plugins_scanning_enabled`, which needs a separate match. Its values are also boolean or null. This entry shows scanning being turned off:

```json
{
  "type": "claude_ai_skill_plugins_scanning_enabled",
  "previous_value": true,
  "current_value": false
}
```

*Can I assume both values are always `true` or `false`?*

No. Null is a permitted value for all four types, so keep it as a third case in any report.